**Organization servers under the local MCP limit**

Administrators of Claude Desktop on 3P can restrict local (stdio) MCP servers in Code sessions without applying that restriction to their own managed servers or to servers from the organization plugins directory. The `.mcpb` and `.dxt` files in that directory get no such exemption and fall under the restriction. The configuration with this scope is `isLocalDevMcpEnabled` set to `false`, combined with an unset `allowedPluginMcpServers` key.